**Style rules for shell scripts that fetch agent files from self-hosted Claude Managed Agents**

These rules cover scripts that use cURL or the `ant` CLI with the Files API, which is in preview on self-hosted servers. A beta is an identifier that a request sends to use such a feature.

**Rule 1: put the files beta where the tool expects it.** For cURL, that's a header:

```text
anthropic-beta: self-hosted-files-2026-12-09
```

For `ant`, it's a flag:

```text
--beta self-hosted-files-2026-12-09
```

**Rule 2: give `ant` session commands a second flag.** They also take `--beta managed-agents-2026-04-01`. Code ported from the SDK may lack it, because SDK session calls add that beta themselves.

**Rule 3: collect outputs in a fixed order.** After the agent's turn ends, wait for `session.files_synced`, the event that the server sends when it has copied that turn's outputs. Next, list events of type `session.error` to learn of outputs that weren't stored. Only then list and download the files. All three stages send both `managed-agents-2026-04-01` and `self-hosted-files-2026-12-09`.

**Rule 4: bound the wait.** Stop polling after a set time, such as 5 minutes. A turn that changed no outputs never yields the event.

**Rule 5: keep the event name in one variable.** File events, `session.files_synced` among them, are in preview and subject to change. They require the files beta, and the SDK has no type for `session.files_synced`, so a Python rewrite would also spell it as a string in a plain list.

**Rule 6: keep hosted and self-hosted settings apart.** A self-hosted server returns `400` when a file request lacks the files beta, while the hosted service refuses the beta.